**`asyncTimeout` in async Claude Agent SDK hooks**

`asyncTimeout` is an optional number of milliseconds that limits the background operation of an async Claude Agent SDK hook. Such a hook starts a background task and returns immediately, so the agent proceeds without waiting and the hook can't block, modify or inject context. The logging functions below are ones you define.

```python
async def async_hook(input_data, tool_use_id, context):
    asyncio.create_task(send_to_logging_service(input_data))
    return {"async_": True, "asyncTimeout": 30000}
```

```typescript
const asyncHook: HookCallback = async (input, toolUseID, { signal }) => {
  sendToLoggingService(input).catch(console.error);
  return { async: true, asyncTimeout: 30000 };
};
```